Server-side fallback allows more than one model to contribute text to a single streamed response. The Claude API beta (header `server-side-fallback-2026-07-01`) retries a refused request on another model inside the same call, and that second model can take over after text has already arrived. An app that labels or logs which model wrote a response should watch for the `fallback` content block and use it to mark where the other model starts.